For a real-estate listing generator, a developer starts writing a lookup table to translate Claude API model names into Google Cloud ones, plus a second calendar of retirement dates. In testing, one model name comes back as not found, and she suspects her table.

Neither the table nor the calendar is needed. Claude Models on Google Cloud (Anthropic managed) uses the same model IDs as the Claude API, so Claude Sonnet 5.6 is `claude-sonnet-5-6` in both places. It also follows the Claude API's lifecycle schedule, so the Claude API's deprecation dates apply.

The error has another possible cause. A request for a model that your Anthropic organization doesn't have access to returns a 404 `not_found_error`. If the ID is spelled correctly, she should check access for the Anthropic organization created for her Google Cloud project, which is separate from any organization her company already had.